"Accessing Claude with the API" is the first module of the Claude Academy course "Claude with Google Cloud's Vertex AI". Its lessons, in order, are Accessing the API, Vertex AI Setup, Making a request, Multi-turn conversations, System prompts, Temperature, Response streaming, Controlling model output and Structured data. A quiz on accessing Claude with the API ends the module.